**Q: I've done agency competitor reports for years. I'm assuming a brief from the AdWhispr Ads plugin only lives in the Claude chat, with no file I can hand over. True? And what does it cover?**

That assumption is mistaken: the brief comes with a downloadable PDF. The AdWhispr Ads plugin for Claude generates a full competitive brief on any brand, and it has five named parts. They are the longevity curve, the top hooks, the longest-running winners, the format mix, and a positioning verdict. The plugin's tool list includes `generate_brief`.